**How far network filtering reaches in Anthropic Sandbox Runtime**

Anthropic Sandbox Runtime (`srt`) is a beta research preview tool that places filesystem and network restrictions on processes at the operating-system level, with network filtering done through a proxy. The filter works at the level of domains: it restricts which domains a sandboxed process may connect to, and it does not otherwise inspect the traffic passing through the proxy. Responsibility for allowing only trusted domains in the policy therefore rests with the user.

A hostname resolves to an IP address, and a permitted name could resolve somewhere unintended. To guard against this, `srt` checks allowed hostnames against a denied set of resolved addresses before a direct dial. A permitted name cannot be pointed at loopback, at link-local addresses, at the host's own addresses, or at an IP listed in `deniedDomains`.

The check has two boundaries. Other private ranges are covered only when they are listed in `deniedResolvedAddresses`. Without that listing, a wildcard entry on a domain whose DNS the user does not control can be aimed at services on the user's LAN. The second boundary concerns upstream hops: connections that leave through `parentProxy` or `mitmProxy` rely on that hop to perform the equivalent check.

The project's README adds a warning about the domain list itself. Allowing a broad domain such as `github.com` may allow data exfiltration, meaning that a sandboxed process could send data out through a permitted service; with `github.com` allowed, a process can push to any repository. The README also states that in some cases it may be possible to bypass the network filtering through domain fronting.